# `promptCacheTtl` and `CLAUDE_CODE_PROMPT_CACHE_TTL` in Claude Code

`promptCacheTtl` is a Claude Code setting, and `CLAUDE_CODE_PROMPT_CACHE_TTL` is an environment variable. Each sets the prompt cache time to live (TTL) for the main conversation: interactive turns, non-interactive `-p` runs, Agent SDK turns, and their inline helpers. The accepted values are `5m` and `1h`, and Claude Code ignores anything else. Both controls need Claude Code v2.1.242 or later.

```bash
export CLAUDE_CODE_PROMPT_CACHE_TTL=1h
```